**New and existing threads with the Claude Tag Linear connector**

Claude Tag's Linear connector, which lets Claude file tickets and post status updates, reaches new and existing threads differently. A new thread in a channel where the connector is on picks it up on its own. An existing thread needs a prompt from a user, who asks Claude to use the service by name, in this case Linear.